**I assumed every basic Zoom Phone call queue operation (create, get, update, delete) comes in both an `:admin` and a `:master` scope. True?**

Three of the four do, but update is the exception. The granular scopes reference in the partner-built Zoom plugin (anthropics/knowledge-work-plugins) lists these OAuth scopes:

| Endpoint | Scopes |
|---|---|
| Create a call queue | `phone:write:call_queue:admin`, `phone:write:call_queue:master` |
| Get call queue details | `phone:read:call_queue:admin`, `phone:read:call_queue:master` |
| Delete a call queue | `phone:delete:call_queue:admin`, `phone:delete:call_queue:master` |
| Update call queue details | `phone:update:call_queue:admin` |

Update call queue details has only the `:admin` form, with no `:master` scope listed.